A freelance developer inherits a tutoring app that chats back and forth with students and lets them pick up yesterday's conversation. He wants to move it to TypeScript Agent SDK 0.3.142, but the code calls `unstable_v2_createSession` and `unstable_v2_resumeSession`, which that version removed along with the rest of the V2 session API.

The migration target is the `query()` API together with the session options it accepts. Each of the app's two needs has its own replacement:

- For the back-and-forth chat, he passes an `AsyncIterable<SDKUserMessage>` as the prompt. This is an asynchronous stream of user messages, such as an `async function*` that yields one message per turn.
- For picking up yesterday's conversation, he sets `options.resume`, which continues a saved session.

With both changes made, the app no longer depends on the V2 session functions, which were last available in Agent SDK 0.2.x.